**Making an MCP server available to Claude**

For Claude to use a Model Context Protocol (MCP) server, your configuration has to give the server a name, the command to run and that command's arguments. These go in a named entry with `command` and `args` fields, nested under the JSON key `mcpServers`:

```json
{
  "mcpServers": {
    "filesystem": {
      "command": "npx",
      "args": [
        "-y",
        "@modelcontextprotocol/server-filesystem@2.4.1",
        "/path/to/allowed/files"
      ]
    }
  }
}
```

This Filesystem entry sets no environment variables. A server that needs them gets an additional `env` object in its entry.